To end up with a short-lived Claude API access token, a Google Cloud workload hands Anthropic the identity token that Google signed for its service account. The exchange depends on two pieces of earlier configuration: Anthropic must have the Google issuer registered, and the workload's Google service account must be bound to a service account on the Anthropic side. Registration, binding and exchange together make up Workload Identity Federation (WIF) for Google Cloud.